**Q: I just added Anthropic's Microsoft Foundry package to my TypeScript app and I'm not sure what to import from it. What's the client called?**

The client class in the Anthropic SDK for Microsoft Foundry is `AnthropicFoundry`. It is a named import from `@anthropic-ai/foundry-sdk`, so it goes in curly braces:

```ts
import { AnthropicFoundry } from '@anthropic-ai/foundry-sdk';

const client = new AnthropicFoundry({
  apiKey: process.env.ANTHROPIC_FOUNDRY_API_KEY,
  resource: 'example-resource', // your Foundry resource name
});
```

The same `AnthropicFoundry` class is used whether you authenticate with an API key, as above, or with Azure AD (Microsoft Entra) through the `azureADTokenProvider` option. The client then calls the Claude API via Microsoft Azure AI Foundry.